**Loaded on demand versus executed in a Claude Code skill**

Some files bundled with a Claude Code skill are there for Claude to read, and others are there to be run. Text that Claude consults, such as API docs or usage examples, comes into context only at the point where it is needed. That describes reference files like `reference.md` and `examples.md`. Code that performs a job gets executed rather than loaded, which describes a utility script like `scripts/helper.py`. Both kinds live in the skill's directory together with the required `SKILL.md`.